Priya's company already limits Claude access to a list of approved network addresses, and she is about to start the first runners for a Claude Code self-hosted environment. That feature, in public beta on Team and Enterprise plans, runs cloud sessions on runner processes inside her own network.

The approved-address setting is IP allowlisting. With it enabled, Priya must add the public egress addresses of her runners and session containers before starting them. If she uses on-demand runners, the address of the orchestrator host that launches them belongs on the list too. With a self-hosted Agent Proxy, she also adds the proxy's outbound address.

She shouldn't rely on the allowlist as a network control for runner or session traffic. The control for that is default-deny egress, meaning outbound traffic is blocked except to named hosts, applied at her own network boundary.